The pre-flight budget in the canva-creator skill, part of Anthropic's small-business plugin, is an estimate Claude is told to give the owner before generating any Canva designs. It multiplies rows by candidates, converts the result to API calls, and asks for confirmation:

```
Pre-flight: "8 Canva rows × 3 candidates = 24 designs, ~120 API calls.
Proceed at default 3 candidates per row?"
```

The skill's gotchas file warns that without this step the owner can hit quota mid-campaign, shown as `RATE_LIMIT_EXCEEDED`, with no clear recovery path.